A Flesch-Kincaid grade level of 10–12 is the readability target Anthropic's Small Business plugin gives Claude for job postings. Alongside it come three things to leave out: gendered language, degree requirements that are unnecessary when experience can validly substitute, and signals such as "rockstar", "ninja", "guru" or "hustle culture". These four points make up the inclusive language checklist in the job-post-builder skill's Job Post Structure Guide.